The steroid receptor example, drawn from lectures, illustrates Answer Seeking Question in the Problem Inversion Strategies reference of Anthropic's Bio-Research plugin. The original question asked for the single receptor for a steroid, but the steroid bound multiple receptors at different affinities, so that question could not be answered. Inverting it produced a new one: how does a finite receptor pool sense infinite lipids? The answer was combinatorial sensing, in which each pattern is a unique "chord". The reference calls this more interesting than the intended finding.